**I run Claude Code with `claude -p`, and if `~/.claude.json` gets corrupted the run just quits on me. Is there some way to make it recover by itself?**

There is, starting with Claude Code 2.1.348, which added `CLAUDE_CODE_RESTORE_CONFIG_FROM_BACKUP`. With it set, `claude -p` does not exit when it finds a damaged `~/.claude.json`. It restores the file from the newest good backup instead. The recovery depends on the setting being present, and Claude Code's changelog describes it for `claude -p` runs. The backup chosen is the most recent one that is good.